A veterinary clinic chain runs an assistant for appointment triage, and its developer is tidying up old prototypes. She writes a cleanup script that loops over saved configurations and tries to erase them, but the method she calls does not exist on the client.

Her prototypes are agents in Claude Managed Agents (beta), where an agent is a saved configuration that sessions run from. Agents have no `delete` method. The only removal operation is `archive`, available as `client.beta.agents.archive` in Python and TypeScript and `client.Beta.Agents.Archive` in Go.

Session Threads follow the same rule. They offer `list`, `retrieve` and `archive` under `client.beta.sessions.threads`, with no `delete`. Her script should therefore call `archive` for both kinds of resource. For agents she should check the list first, because archiving an agent cannot be undone.